**What turning off Cloud does in Claude Science**

The **Cloud** setting in **Organization settings > Claude Science**, on Team and Enterprise plans, lets members run code in Anthropic's cloud and needs **Chat and Cowork unified** on. With **Cloud** off, Claude Science's tools run code only in the other places the Owner allows. Claude can still run commands in the cloud, though, because that is controlled by **Cloud code execution and file creation** in **Organization settings > Capabilities**. Leave that second setting on: without it, Claude Science can't run analyses or skills in chats.